Switching Claude accounts in the middle of an ultrareview (`/code-review ultra`, Claude Code's research preview cloud review) doesn't necessarily end it, because the review may run to completion under the account that launched it. Getting it back takes two steps, and they apply while the review is still in progress. First, sign in again as the launching account. Second, reopen the conversation to re-attach the review, using `claude --resume`.